Waiting for the tool to finish and then sending a single final result is the right pattern for one kind of tool in the Claude Messages API, even when the request uses async tools for other calls. No `status: "running"` result should go first, no later result should follow, and no text, image or document should share the result's `content`. The tools that need this handling are those able to return `tool_reference` blocks. Adding other content beside those blocks triggers the 400 error `cannot be mixed with other content`.